# Design Note: State and Ownership in a Room Booking MCP Server

**Context.** Staff book meeting rooms by asking Claude, which calls the company's MCP (Model Context Protocol) server. An event such as a team offsite may need a main room and two breakout rooms, and staff often add them one at a time over several days. The `create_event` tool starts planning an event, and `add_room` books a room for one. Staff sign in with their own accounts through OAuth.

**Constraint.** `add_room` depends on a record that `create_event` made. MCP sessions, which older versions of the protocol used to group a series of tool calls, do not exist in the current version. The server must link related calls by its own means.

**Decision.** The server links calls with a handle, an ID named `event_id` that Claude receives and later sends back. The code changes in two places:

1. `create_event`, which creates the record, generates a unique `event_id`, saves the event under it and returns it to Claude.
2. `add_room`, and any other tool that reads or changes an event, takes `event_id` as an input and finds the event with it.

**Ownership.** Because staff have their own accounts, the server saves who may use each `event_id`. Two reasonable policies are the creator alone or everyone on a team. A request from someone outside the saved list is refused, even when it carries a valid handle.

**Identifying the caller.** The server reads the `subject` field of the OAuth access token that arrives with each request. Setting that field is a prerequisite for the ownership check: `subject` is `None` for everyone until the developer sets it.